**Select the replacement directly instead of removing first**

Removing a workspace's old Amazon S3 bucket and adding the new one afterward opens a gap in which new Sealed Safety Data can end up in Anthropic-managed storage. Avoid the gap by choosing the new bucket while the old one is still selected. In the Claude Console, for a workspace in the Enterprise Frontier Safeguards beta, that choice sits under **Sealed Safety Data storage**. If the old bucket also appears under **Safety Case and Transcript storage**, change it there too before saving.